`user` is an organization role in a Claude Console organization. It grants access to the Console and the playground, without API keys. The recommended practice is to invite new members as `user` and promote them when they need more. With the Admin API in the Anthropic Python SDK (`anthropic>=1.1.0`), on an admin-authenticated client, the invite looks like this:

```python
invite = client.beta.organization.invites.create(
    email="new.teammate@example.com", role="user"
)
```